**Q: My understanding is that the legal-clinic plugin limits setup to the supervising attorney because of the student practice rule. Is that the reason?**

Yes. The `cold-start-interview` skill in Anthropic's `legal-clinic` plugin (repository anthropics/claude-for-legal) explains that a clinic runs on a student practice rule, which requires supervision by a licensed attorney, solicitor, barrister or other authorised legal professional in the clinic's jurisdiction. The choices made at setup, including the supervision model, consequential-action gating and the ethics preconditions, are that supervising attorney's call, and the role question exists to route them to the right person. Once the user confirms being the supervising attorney, Claude is told to record the role in the plugin config under `## Who's using this`, along with the attorney's name and jurisdiction.